# What a Workspace Policy update records in the Compliance API

The Claude Compliance API lists an organization's activities through `GET /v1/compliance/activities`. When an organization updates its Workspace Policy, the feed records an activity of type `org_workspace_policy_updated`, whose object is named `OrgWorkspacePolicyUpdated`. Four members describe the policy as it stands after the update: `external_key`, `human_review`, `safeguards_storage` and `transcripts_storage`. A member is included only when the organization is enabled for it, and each may also be null.

The requirements in all four members apply to Workspaces that retain inference data.

**Customer-managed keys.** `external_key` states whether such a Workspace needs a customer-managed key and which keys are acceptable. Type `optional` means no key is needed. Type `required_any` demands a key but allows any. Type `required_specific` demands a listed key or one bound to the Workspace's user profile.

**Human review.** `human_review` has its own vocabulary, because the question is on or off. With `optional`, a Workspace may have human review in either state; `required_enabled` means it must be on, and `required_disabled` means it must be off.

**Safeguards data.** `safeguards_storage` states whether safeguards data must be kept in External Storage, and which storage qualifies. Its types mirror those of the key rule: `optional` (External Storage is not needed for this purpose), `required_any` (it is needed, and any storage is allowed) and `required_specific` (listed storage, or storage bound to the Workspace's user profile).

**Transcripts and cases.** `transcripts_storage` covers a different body of data: whether a Workspace must keep copies of its transcripts and cases in External Storage, and which storage it may use. Its value is an `Optional`, `RequiredAny` or `RequiredSpecific` object, or null.